The general usage view is where Claude Code activity appears for an organization on Claude Platform on AWS; a separate screen for it doesn't exist there. A team counting on automatic rate limits for Claude Code, or on an API for its analytics, won't find them either. Those two capabilities are the Claude Code workspace and the Claude Code Analytics API, and neither is currently offered on Claude Platform on AWS.